**Q: I'm building my first MCP server and plan to submit it as a Claude connector. At what point will I see connector errors, and do end users get different ones?**

The messages are the same for you and for your users. A connector is an MCP server that someone uses from inside Claude, and its errors show up in Claude itself, on claude.ai or in the desktop app. They occur at two moments: while a person connects the server and signs in, or later in a conversation when Claude calls one of your tools. This applies to both custom and directory connectors. You will usually run into the errors first, while testing your server as a custom connector before you submit it. After it is listed, your users see that identical wording.